Marisol runs billing for a small orthopedic practice, and every afternoon she faces a stack of visit write-ups that need procedure codes before claims can go out. She wants help turning what the clinicians wrote into those codes.

The `procedure-coding` skill does this kind of work. It belongs to the Claude for Healthcare plugin in Anthropic's GitHub repository anthropics/healthcare, and it assigns CPT and HCPCS Level II procedure codes from encounter documentation. She installs the plugin with:

```
/plugin marketplace add anthropics/healthcare
/plugin install healthcare@healthcare
```

The plugin's README sets limits that apply to her plan. Everything in it is experimental and provided as-is for evaluation against test or sandbox systems. It is not validated for clinical use and should not drive patient-care or coverage decisions without qualified human review. Marisol therefore tries it on test encounters and has a qualified coder check the results.